**Can a nightly job compare our organization's IP allowlist against the version we keep in Git and correct any drift?**

The Admin API has the two operations such a job needs. On December 9, 2026, it gained the ability, in beta, to read an organization's IP allowlist and to replace it. Both Claude Console organizations and Claude Enterprise (claude.ai) organizations are covered.

Your job would read the current allowlist, compare it with the Git copy, and replace the list when they differ. The write operation is a replacement of the allowlist, so build the list you want to end up with. Before writing the job, check "Manage the IP allowlist with the Admin API" for the credentials, the beta header, and the limits.